A product manager at a legal software company is listing what an AI model must do before she picks one. Her users work with long contracts and filings and expect careful analysis without a long wait.

Her list closely matches one given by Jeff Reihl, an Executive VP and CTO quoted on Anthropic's Claude on AWS page. He said legal use cases require high-quality technical analysis, long context windows for processing detailed documents, and fast outputs. A context window is the amount of text a model can take in at once, which matters when a document is lengthy. Reihl said those requirements were the reason for his company's choice: "That's why we've chosen Claude on Amazon Bedrock as an important part of our AI strategy." Claude on Amazon Bedrock is the Claude API option in which AWS fully manages the models.